Kenji is an independent geologist who pays for his own Claude Pro subscription. He wants Claude to clean his core-sample measurements and run the statistics, and he assumes he needs an administrator to unlock something first.

He can do it himself. Claude Science, a beta set of tools for scientific research in Claude, is turned on directly by the user on Pro, Max and Ultra plans:

1. Go to claude.ai/science.
2. Select **Turn on Claude Science**.
3. Follow the steps to set it up.

Once that is done, Kenji can use Claude Science in chat on the web, desktop and mobile, guiding the analysis while Claude cleans the data and writes and runs the code. Team and Enterprise plans work differently, since an Owner must set up Claude Science for the organization before members can turn it on.